Only two conditions let Claude drop to raw SQL using the `references/*.md` docs under Anthropic's instructions: a keyword search of the semantic layer's measures and dimensions turns up no relevant metric, or the spec fails to compile. Before either can occur, Claude has to load the governed semantic layer and run that discovery search, and in the normal case it then builds a spec, compiles it to SQL and executes it. These four steps (Load, Discover, Compile + run, Fallback) form the required semantic-layer workflow in the warehouse skill skeleton Anthropic shared on June 3, 2026.